**Can a `read:org_audit` key list our Claude Enterprise members and groups?**

*I'm building a report that only reads data, and the Admin API key I already have carries that scope.*

It can. In the Admin API user management beta for Claude Enterprise organizations, released on July 14, 2026, an Admin API key with the `read:org_audit` scope could call every user-management `GET` endpoint. The headers differed by resource. Member and invite requests took no beta header. Group and custom-role requests required this one:

```
anthropic-beta: ce-user-management-2026-07-13
```

For your report, that means the member listing goes out without a beta header, and the requests that read groups or custom roles must include it. The statement about the `read:org_audit` scope covered the `GET` endpoints.